An email that Claude reads to summarize a thread or draft a reply is included in the prompt, which goes to `api.anthropic.com` and falls under standard API retention. This is the data path of Claude for Outlook when the add-in connects directly to Anthropic. No index or copy of the mailbox is kept on a server by the add-in, whether prompts go to Anthropic directly or to a third-party platform such as Amazon Bedrock or Vertex AI.